An application that gives the Anthropic Python SDK its own timeout, transport, limits or HTTP client has to construct those objects from `httpx2` instead of `httpx` once it upgrades from `0.x` to v1. Because `httpx2` has the same classes as `httpx`, the client setup below needs only its first line changed, from `import httpx` to an aliased import:

```python
import httpx2 as httpx  # was: import httpx
from anthropic import Anthropic, DefaultHttpxClient

client = Anthropic(
    timeout=httpx.Timeout(60.0, connect=5.0),
    http_client=DefaultHttpxClient(
        proxy="http://my.proxy.example",
        transport=httpx.HTTPTransport(local_address="0.0.0.0"),
    ),
)
```